**Handed a security ticket in the middle of feature work**

A backend developer at an online furniture retailer has been assigned a high-priority vulnerability two days before a feature deadline. He dreads starting the patch from an empty editor.

Checkmarx Remediation Assist is made for this step. It is the fix agent in the Checkmarx application security platform, with reasoning powered by Claude. It takes a vulnerability that has already been prioritized and turns it into a fix ready for review. In Checkmarx, that prioritization is the job of Triage Assist, which ranks findings by real-world risk in the customer's environment.

For the developer, the task changes from authoring to reviewing: he begins with a proposed fix and examines it. Checkmarx's Claude Marketplace listing gives the purpose as developers spending less time writing patches from scratch.